**Q: With the unified HIPAA configuration applied, does "Package managers only" give Claude Code cloud sessions the usual default allowlist?**

No, sessions don't get the whole default allowlist. An Owner finds the **Domain allowlist** row under the **Allow network egress** toggle at **Organization settings > Capabilities**. For sessions in **Default** and other personal environments, the two usable values are:

* **Package managers only**: allows the npm, Yarn, PyPI, and crates.io registries and a few other hosts, such as Ubuntu's package archives and `raw.githubusercontent.com`.
* **None**: allows only the hosts listed under **Additional allowed domains**.

Any other host goes in **Additional allowed domains** by its exact name. Avoid **All domains**, because cloud sessions can't reach any domain allowed there while it's selected.